**My Claude API request with the PowerPoint Skill finished, but nothing showed up on my machine. Where did the presentation go?**

It is in the code execution container, where the Agent Skill created it and saved it as a file. The Messages API response gives you a file reference containing a file ID, and getting the document onto your disk takes two further steps. First, extract the file ID from the response content. Second, hand that ID to the Files API to download the file. In the Python SDK, once `file_id` holds the ID and `output_path` holds a destination, the second step is:

```python
file_content = client.files.download(file_id=file_id)
file_content.write_to_file(output_path)
```

After those two lines run, the presentation is saved locally at `output_path`.